# Questions and answers about `claude_code.retention_sweep` attributes

Claude Code v2.1.227 or later sends this OpenTelemetry event for its retention sweep, which deletes data older than `cleanupPeriodDays`.

**Does `period_days` of `30` mean that nobody set a period?**
Check `used_default`. It is `"true"` when the value fell back to `30` and `"false"` otherwise. `period_days` is `cleanupPeriodDays` from merged settings after any `settings.read` hook change, or `30` if that leaves the key unset. On a skipped (paused) sweep, it is what would have applied, judging by the readable settings sources.

**Why is `session_files_deleted` higher than `transcripts_deleted`?**
The second counts only the top-level `~/.claude/projects/*/*.jsonl` transcripts. The first adds per-session companions like sidecars, recordings and tool results.

**Why did some expired transcripts survive?**
The Claude Desktop and Cowork rule may have kept them. From v2.1.248, `transcripts_exempted_desktop` reports how many, and `files_past_cutoff`, the count of failed deletions, leaves them out.

**Which `skip_reason` values point to `/status`?**
There are two. `"settings_unknowable"` means a settings source was unreadable or unparsable, which could hide a value for `cleanupPeriodDays` or `desktopSessionCleanupPeriodDays`. `"settings_invalid_key_set"` means validation errors exist while either key is explicitly set, so the default might delete or keep files against it. Repair the errors that `/status` shows on that machine, and a later session can sweep.

**Why does an SDK session report `"user_source_disabled"`?**
Its `settingSources` option, like the `--setting-sources` flag, can exclude user settings. The reason appears when user settings are excluded and no enabled source provides `cleanupPeriodDays`.

**Where does `"remote_settings_unknowable"` come from?**
It comes from Claude Desktop's Code tab on a third-party deployment, when a request for server-managed settings brought no usable response and `cleanupPeriodDays` may therefore be unseen.